**Decision guide: direct or programmatic tool calling in an MCP client**

A Model Context Protocol (MCP) client can let the model invoke tools in two ways.

**Direct tool calling** makes each invocation a round trip. The model generates a call, the client executes it, and the complete result flows back into the model's context. In a chained task, such as reading a document, transforming it and writing it somewhere else, every intermediate result travels through the model, which consumes tokens and adds latency.

**Programmatic tool calling**, sometimes called "code mode", lets the client compose tool calls. The model writes code that calls the tools, the code runs in a sandboxed environment, and only the final result comes back to the model.

An illustrative comparison shows the scale. Direct calling passes about 100K+ tokens of intermediate results through the model. Programmatic calling sends a script of roughly 200 tokens to the sandbox and receives a summary of roughly 15 tokens.

Three questions help with the choice.

- *Does the task chain tools and produce intermediate data that the model has no use for?* If so, programmatic calling uses MCP tools and resources more efficiently.
- *Can the client implement a sandbox?* Programmatic calling requires one.
- *Do the tools provide an `outputSchema`?* The host generates typed sandbox functions from each tool's arguments and this optional schema, and it yields precise return types. A missing schema does not rule out code mode: the simple path is a generic type such as `any` or `string`, with the unstructured output handled downstream. The real fix is for server authors to supply `outputSchema`.